Starting small and growing later is possible when a developer understands the basic cycle behind prompt testing, rather than any one tool. Open source and paid options both exist, and there are many ways to put the pieces together, but underneath them sits the same goal of improving a Claude prompt in a systematic way through objective measurement. That cycle of drafting, testing against sample inputs, grading and revising is the prompt evaluation workflow described in Claude Academy's Building with the Claude API course.